Running one chart in isolation costs more than running it as part of routine traffic: roughly $0.12 USD extra on Claude Fable 5.1 and $0.03 USD extra on Claude Opus 5.5 or Claude Opus 5, in Anthropic's Chartography chart-reading runs. The saving arises when the same agent had another session within the last 5 minutes. The opening request then gets the shared tools and system prompt as a prompt cache read on Claude Managed Agents.